**Implementation Guide for HIPAA Entities**

The Implementation Guide for HIPAA Entities is published on the Anthropic Trust Center. It lists the status of every feature in the HIPAA-ready Claude Enterprise offering and is the authoritative source on that status. The guide also contains the detailed implementation requirements and technical specifications. Viewing it requires an access request, and requests from domains that match existing customer accounts are approved automatically. It can also be downloaded directly during the HIPAA setup flow.